**I've always figured it's cleaner to ask Claude for one document at a time. Should I request the offer email, the offer fields, and the deck separately?**

For related outputs like these, ask Claude Cowork for them together. When one prompt names the candidate email, the filled offer, and the deck, the three artifacts agree on title, numbers, and start date because they were written together. In practice, that means a single request that tells Claude to fill out the offer fields for your review, draft a warm email to the candidate that sets up the call, and build a short HTML presentation for the offer call. The details the candidate reads in the email then match what appears in the offer and on the screenshare.